**Adding external integrations to a plugin**

When a Claude Code plugin needs external integrations that join Claude Code's tool system, it declares MCP servers. Nobody has to launch them by hand, since enabling the plugin is what starts them. The plugin-structure skill in Anthropic's plugin-dev plugin says the JSON that describes them goes either directly inside the `plugin.json` manifest or in a separate file in the plugin's root directory, called `.mcp.json`.